**Hiding closed and deleted conversations from my dashboard**

*I want only "live" local sessions from the Compliance API. What do I filter on?*

Neither concept exists on these objects. A local session, meaning one that runs on a user's machine in a Claude Enterprise organization, has no `status` field because the server tracks no lifecycle for it, and it has no `deleted_at` field either. Retention alone decides whether it is visible.

Add-in deletions show the consequence. When a user deletes a conversation in Claude for Microsoft 365, or in the Claude add-in for Google Docs, Google Sheets, or Google Slides, the deletion happens only on the client. The API keeps listing that session until retention removes it. For recency, the object does carry `updated_at`, the time of its last retained call.